`client-comms/[case-id]/log.md` is the path of each client communication log in the Claude for Law School Clinics plugin (`legal-clinic`, in Anthropic's anthropics/claude-for-legal repository). The `[case-id]` part is the folder name, and it must match the ID the case carries elsewhere, such as in the intake record and the `case_id` in `deadlines.yaml`. One case equals one folder.

```
client-comms/
├── _README.md                     # this file
└── [case-id]/
    └── log.md                     # append-only running log
```